# Questions and answers: when to start a new message thread yourself

The SDK thread helper for Claude API message threads (beta) normally decides between create requests, which send the full conversation, and continue requests, which send only new messages. Its params (`thread.params` in Python, `thread.Params` in C# and Go) hold the fields and conversation needed to begin a fresh thread.

**Why is the full conversation uploaded on every turn while fallbacks are firing?**
With server-side fallback on the Claude API, the API stores none of the turns that a fallback model writes. The helper therefore sends a new create request each time, until the model you requested answers and continue requests resume. If you would rather stay on the fallback model, build a new thread from the params using that `model` and no `fallbacks`.

**Why did a 404 error follow compaction?**
Compaction at a token threshold, available with threads on the Claude API, Claude Platform on AWS and Claude in Microsoft Foundry, returns `stop_reason: "compaction"` with a summary block. The helper's next turn gets a 404, after which it replays everything including the block or stops using `thread`. Since messages precede the block in a replay, the API might not store it, which leaves the helper replaying each turn or running unthreaded. A new thread whose `messages` is one `assistant` message with only the block, provided its `content` isn't `null`, sends just the summary.

**My stream dropped, and the kept part ends in tool calls. Do I need a new thread?**
Ordinarily you answer those calls in your next message. A strict tool or a JSON output format changes that: leave the calls unexecuted, and start a new thread with a create request that excludes the response and ends with your last message. If the params end with that `assistant` message, remove it from `messages` first.